At an architecture firm, the office manager says yes to requests for a bigger Claude spending cap by clicking a button in the firm's own approvals tool. Diego maintains that tool in Go and needs the click to record the decision with Anthropic too.

He can call `client.Organization.SpendLimits.IncreaseRequests.Approve` from the Anthropic Go SDK. Its three arguments are a context, the ID string of the spend limit increase request, and an `anthropic.OrganizationSpendLimitIncreaseRequestApproveParams` body. The SDK sends POST `/v1/organizations/spend_limit_increase_requests/{spend_limit_increase_request_id}/approve`. Diego's handler should expect a response type specific to approval, `*anthropic.OrganizationSpendLimitIncreaseRequestApproveResponse`, rather than the `*anthropic.SpendLimitIncreaseRequest` that `Get` returns.

```go
// body is an anthropic.OrganizationSpendLimitIncreaseRequestApproveParams
res, err := client.Organization.SpendLimits.IncreaseRequests.Approve(ctx, spendLimitIncreaseRequestID, body)
if err != nil {
	return err
}
```